**Q: I'm new to this. What does a complete sub-agent entry look like in Anthropic's Agent SDK workshop, and what do I fill in?**

You fill in four fields of an `AgentDefinition`, the object describing a sub-agent: `description`, `prompt`, `tools` and `model`. The entry goes into the `SUBAGENT_CATALOG` dict in the Python repository anthropics/agent-sdk-workshop. This one defines a translator:

```python
"translator": AgentDefinition(
    description=(
        "Translates text between languages. Use when you need to "
        "present content in a different language than the source."
    ),
    prompt=(
        "You are a professional translator. You will receive text "
        "and a target language. Produce an accurate, natural-sounding "
        "translation. Preserve tone and register. If a term doesn't "
        "translate cleanly, use the closest equivalent and note it "
        "in brackets."
    ),
    tools=[],  # translator works from the prompt, no tools needed
    model="haiku",
),
```

The first field guides delegation, the second is the system prompt, the third lists usable tools, and the fourth picks the model.